A product manager at a maintenance-manual search tool is writing the runbook for checking which customers qualify for Anthropic's program. Her draft says "export from the web dashboard," but she can't find the button.

The Claude Console has no download for the Enterprise Frontier Safeguards (EFS) eligibility list. A platform that offers EFS to its customers can get the list in two ways.

The first is to download it with the API. The samples for the list and for marking customers need the latest version of the client SDK or the `ant` CLI, so her runbook starts with an update step.

The second is for a platform that can't use the API: ask the Anthropic account team for the list and for each new version. Each one arrives as a CSV file with that version's ID.

A platform whose customers apply to Anthropic directly doesn't get the list.